**Q: From the feature summary, it looks like the Kubernetes MCP Server stops at get, describe, create, apply, delete and logs. So there's nothing for patching or scaling?**

It goes further than those six. The feature summary on the Kubernetes MCP Server's listing in the Claude plugin marketplace ends with "and more," and the full tool list names five additional kubectl tools:

- `kubectl_patch`
- `kubectl_rollout`
- `kubectl_scale`
- `kubectl_context`
- `kubectl_generic`

Patching and scaling therefore each have a dedicated tool, `kubectl_patch` and `kubectl_scale`. Together with `kubectl_get`, `kubectl_describe`, `kubectl_create`, `kubectl_apply`, `kubectl_delete` and `kubectl_logs`, that makes eleven tools with the `kubectl_` prefix. The listing gives these five by name only, without describing their parameters.